**Q: Our team is on Vue. Isn't Modern Web Guidance written for React projects only?**

No. Modern Web Guidance works across frameworks, and its listing in the Claude marketplace names Vue along with React and Angular. The plugin's guidance is framework-agnostic, meaning it is not tied to any single framework. That guidance is adapted to the user's specific setup, so a Vue team's coding agent gets it fitted to a Vue project, and the same approach applies to a React or Angular codebase.